**Worked example: four questions for Claude about a business in Xero**

Suppose a business owner has added the Xero plugin from the Claude marketplace. The plugin gives access to Xero financials from any Claude conversation, and its listing names four things to check directly from Claude: P&L (profit and loss), cash position, outstanding invoices and top customers. The questions below are illustrative, and each is matched by name to the listed tools.

1. *"What was our profit and loss last quarter, compared with the same quarter a year ago?"* The tool named for this subject is `get_profit_and_loss`. The question relies on two features that the listing claims for its real-time financial summaries: flexible date ranges and year-over-year comparisons.
2. *"How much cash do we have?"* The matching name is `get_cash_position`. A broader question about where the business stands points to `get_financial_position`.
3. *"Which invoices are still unpaid?"* Four tools cover invoices and receivables, meaning money that customers owe: `get_invoices`, `show_invoices_summary`, `get_repeating_invoices` and `get_aged_receivables`.
4. *"Who are our biggest customers?"* This corresponds to `get_top_customers_by_revenue`, whose name gives revenue as the measure.

Questions 1, 2 and 4 together touch all four financial summary tools: `get_financial_position`, `get_cash_position`, `get_profit_and_loss` and `get_top_customers_by_revenue`. If one of the answers calls for a closer look, the listing says that the plugin surfaces links back to Xero for deeper analysis, so the owner can continue the work there.